Mei builds two features of a mobile game in parallel, each in its own git worktree, a separate working directory of one repository. She wanted Claude to move from one to the other within a conversation, and she wanted to clear out leftover worktrees with ordinary git commands afterward.

Two changes in Claude Code 2.1.157, released May 29, 2026, addressed this. `EnterWorktree` gained the ability to switch between Claude-managed worktrees mid-session, so Mei did not need a new session for the second feature. The release also began leaving worktrees managed by Claude unlocked when the agent finished, so that git could clean them up:

```bash
git worktree remove <path>
git worktree prune
```

Both changes were stated for Claude-managed worktrees specifically, which is the kind Mei was using.